**`resized_size()`: the reference resize calculation for Claude vision**

`resized_size(width, height, max_edge, max_tokens)` is a reference implementation from Anthropic's vision coordinates guide, under "Resize your image before uploading". It computes the exact size Claude resizes an image to before padding. An image already within the limits comes back with its dimensions unchanged. The Python signature in the Claude Cookbook zoom tool, with defaults for high-resolution-tier models such as claude-fable-5 (use 1568 for both on standard-tier models):

```python
MAX_EDGE = 2576
MAX_TOKENS = 4784

def resized_size(
    width: int,
    height: int,
    max_edge: int = MAX_EDGE,
    max_tokens: int = MAX_TOKENS,
) -> tuple[int, int]:
    ...
```